One workspace, identified by its ARN, can lose batch submission and file upload on Claude Platform on AWS without the Deny applying to `*`. In the IAM statement below, the ARN names region `us-west-2`, account `123456789012` and workspace `wrkspc_01AbCdEf23GhIj`. This is the feature lockdown for a Zero Data Retention (ZDR) sensitive workspace. Pair it with an Allow policy, and remember that it covers creation only.

```json
{"Effect": "Deny", "Action": ["aws-external-anthropic:CreateBatchInference", "aws-external-anthropic:CreateFile"], "Resource": "arn:aws:aws-external-anthropic:us-west-2:123456789012:workspace/wrkspc_01AbCdEf23GhIj"}
```